**Q: Could someone show me the whole curl command for retitling a Managed Agents session on Claude Platform on AWS? I keep missing pieces.**

This call to the Update Session operation (beta) sets the title to "Order #1234 inquiry":

```bash
curl https://aws-external-anthropic.$AWS_REGION.api.aws/v1/sessions/$SESSION_ID \
    -H 'Content-Type: application/json' \
    -H 'anthropic-version: 2026-10-21' \
    -H 'anthropic-beta: managed-agents-2026-04-01' \
    --aws-sigv4 "aws:amz:$AWS_REGION:aws-external-anthropic" \
    --user "$AWS_ACCESS_KEY_ID:$AWS_SECRET_ACCESS_KEY" \
    -H "x-amz-security-token: $AWS_SESSION_TOKEN" \
    -H "anthropic-workspace-id: $ANTHROPIC_AWS_WORKSPACE_ID" \
    -d '{
          "title": "Order #1234 inquiry"
        }'
```

Six variables need values: `AWS_REGION`, `SESSION_ID`, `AWS_ACCESS_KEY_ID`, `AWS_SECRET_ACCESS_KEY`, `AWS_SESSION_TOKEN` and `ANTHROPIC_AWS_WORKSPACE_ID`. The region is used twice, in the hostname and in the SigV4 signing string. The `--aws-sigv4` and `--user` options sign the request with AWS credentials, so the command has no Anthropic API key. The last two headers carry the session token and the workspace.